**Structuring a Deck in Anthropic's pptx Skill**

A skill is a folder of instructions, scripts and resources that Claude loads for a specialized task. The pptx skill in Anthropic's anthropics/skills GitHub repository covers PowerPoint files, and its advice on content starts with a single rule: each slide carries one message. A deck then advances theme by theme and message by message.

For the deck as a whole, the skill names the pyramid as a common structure. The main message comes up front, followed by an executive summary that previews the sections. The sections themselves come next, and a conclusion closes the deck, usually with next steps that act on the findings.

Three things shape how a given deck is built. The first is size: a short deck might not need an introduction and a conclusion, and a long one might need dividers between topics. The second is purpose. Claude is told to build toward what the deck is for, which may be a decision, consensus, a celebration, resolving a disagreement or opening a discussion.

The third is use. A live deck gets narration and possibly discussion, whereas a pre-read has to carry the whole narrative itself. Executives in a live meeting need few words and highly visual slides. Detailed, word-heavy slides are sometimes right for subject-matter experts or for a deck read offline, and analytical reports lean on charts and tables.

Length follows the talk when a deck is presented live. The skill allows about 1.5 to 2 minutes per slide, and it leaves time for questions if there will be any.